**Handling tool errors and writing Python in a Claude computer use quickstart**

When a tool fails in the Computer-Use Demo, the claude-quickstarts CLAUDE.md directs contributors to the custom error type `ToolError`. That rule sits beside several others for the demo's Python code: annotate the type of every parameter and every return, build classes as dataclasses and abstract base classes, and sort imports with isort and its combine-as-imports option. For naming, class names take PascalCase while variable and function names take snake_case.